**Q: How does my Linux bot find out that it joined a Zoom Video SDK session, hit an error, or that people came and went?**

All of those events arrive through `IZoomVideoSDKDelegate`, the main event interface that you implement and register with `addListener`. The Video SDK Linux guide in the Zoom plugin for Claude shows three session callbacks and two user callbacks:

```cpp
virtual void onSessionJoin() override { /* Session joined */ }
virtual void onSessionLeave() override { /* Session left */ }
virtual void onError(ZoomVideoSDKErrors errorCode, int detailErrorCode) override { /* Error occurred */ }

virtual void onUserJoin(IZoomVideoSDKUserHelper*, IVideoSDKVector<IZoomVideoSDKUser*>*) override { /* Users joined */ }
virtual void onUserLeave(IZoomVideoSDKUserHelper*, IVideoSDKVector<IZoomVideoSDKUser*>*) override { /* Users left */ }
```

`onError` gives you a `ZoomVideoSDKErrors` code plus an integer detail code. `onUserJoin` and `onUserLeave` each receive an `IZoomVideoSDKUserHelper*` and a vector of users rather than a single user.